Seconds after a bakery owner taps "Yes" on her phone, the C# backend places the flour order that the agent asked for. The developer wired the tap directly to the purchase. On Claude Managed Agents (beta), that is one step early: an `"allow"` confirmation for a custom tool call (a tool the client executes) can sit queued and still be dropped. The safe trigger is the server's echo of the confirmation with `ProcessedAt` set. So the backend parks the call in a dictionary named `approved` when the owner says yes, sends the confirmation, and orders only once this case matches:

```csharp
case BetaManagedAgentsUserToolConfirmationEvent echo when echo.ProcessedAt != null:
    if (approved.Remove(echo.ToolUseID, out var confirmed) && echo.Result == "allow") await Run(confirmed);
    break;
```

`Run` is the backend's function that executes the tool and sends its result. Removing the entry takes the call out of the waiting set as it runs.